The response schema in structured outputs, sent to the Claude API through `output_config.format`, has a limited scope. It applies only to Claude's direct output. Tool calls, tool results, and thinking (the reasoning Claude does before its final response) are not subject to it. As a result, Claude can think freely and still deliver structured output in the final response.